**Q: My understanding is that Origin says its answers in Claude are drawn from our own data rather than estimated. Is that what it claims?**

Yes, that matches the claim. The Origin plugin's listing in the Claude marketplace states: "Every answer comes from your real data — never inferred, never stale." The data in question is your live endpoint telemetry, which the listing says Origin Analytics connects to Claude through a typed analytics graph spanning endpoints, identities, sessions, prompts, and files. Both parts of the statement, that answers are not inferred and that they are not out of date, are the listing's own claims about the product.